Names, numbers, dates, exact wording, and links are hard to rebuild once lost, so a conversation summary should keep them exactly. What was requested, decided, preferred, or set as a constraint needs exact statement too. Four more categories belong in the summary: difficulties and their handling, approaches raised, tried, or dropped and why, present status, and unresolved or promised items. These six make up the preservation list in Anthropic's summarization instruction for client-side compaction with Claude Fable 5.1, which begins "Summarize the transcript inside `<summary></summary>` tags."